An analyst whose company is on Claude's Enterprise plan opens a budget workbook in SharePoint without trouble. When he asks Claude to summarize the same file, the request is refused. A few emails he can see in Outlook are also absent when Claude lists a folder.

The cause may be blocked sensitivity labels. On Enterprise plans, an organization can block some Microsoft Purview sensitivity labels in Claude. The Microsoft 365 connector then refuses any file or email that carries a blocked label, and also any whose label can't be determined. The refusal applies even when the user can open the item in Microsoft 365. Mail folder lists leave these emails out.

Because the block is the organization's choice, his own access to the workbook doesn't override it. The practical step is to ask his admin whether the file's label is blocked in Claude.